The skill installer in the Legal Builder Hub plugin, part of Anthropic's `claude-for-legal` repository, displays the full raw `SKILL.md` file of a community skill before anything is written. It does not substitute an AI summary. The plugin's README gives the reasoning: "A summary is a convenience; a skill that does something dodgy has to do it in text the raw display will show."